**Our iOS codebase is still mostly Objective-C. My understanding is that the Zoom Virtual Agent iOS samples behave the same at the bridge level whether I read the Swift one or the Objective-C one. Have I got that right?**

Yes, according to the Virtual Agent iOS reference map in the partner-built Zoom plugin, a Claude plugin kept in Anthropic's knowledge-work-plugins GitHub repository. Among its observed sample patterns, the map states: "Objective-C and Swift variants expose equivalent bridge behavior." The Zoom Virtual Agent iOS samples come in both languages, and the map found that the bridge works equivalently in each. This is the plugin's observation about the sample code, and it concerns bridge behavior specifically.